**Surely a BAA with Anthropic helps us qualify for EFS on Bedrock?**

*My understanding was that a Business Associate Agreement with Anthropic opens up more enterprise features. Wouldn't it make Enterprise Frontier Safeguards on Amazon Bedrock easier to get?*

For this feature on this platform it works the other way. When a company has a Business Associate Agreement (BAA) with Anthropic, Enterprise Frontier Safeguards (EFS) is not currently available to that organization on Amazon Bedrock, where EFS is in beta. The limit is tied to the organization and its agreement with Anthropic. Don't confuse it with the rule involving a cloud provider's BAA, which is about traffic: EFS must not carry protected health information (PHI), even where such a BAA with the cloud provider exists.